**Q: I'm copying our bootstrap server's settings into a temporary Claude Desktop profile for an outage. I assume the retention settings should come along too?**

No, leave them out. Before you set `bootstrapEnabled` to `false`, remove `chatSessionRetentionDays`, `taskSessionRetentionDays` (earlier name `coworkSessionRetentionDays`), and `codeSessionRetentionDays` from the profile, including values that it had before the outage. On Windows, delete them from the registry too, because Windows keeps values that a `.reg` file leaves out.

With a retention period in the profile, Claude Desktop can delete idle sessions minutes after the restart. That includes sessions that your server's settings keep, for example under a legal hold, and deleted sessions can't be recovered. Your server's retention periods apply again when the app uses your server.